The retryable failures for most methods of the Anthropic Go SDK, `client.Messages.New()` included, form a short list. By HTTP status, they are 408 Request Timeout, 409 Conflict, 429 Too Many Requests and 5xx server errors. Connection errors and timeouts also qualify. A separate, narrower rule covers some create methods, such as `client.Beta.Agents.New()`, to avoid duplicate resources: those are retried only after a 429 response or when the SDK couldn't connect and so never sent the request.